**Two checks instead of one**

A board-game publisher answers rules questions from Lambda functions that call the Claude API. Several people edit the pattern saying which IAM role is trusted, and the lead developer dislikes that one careless edit could decide who gets in.

Workload Identity Federation (WIF) lets the federation rule carry a second test. Besides `subject_prefix`, which should hold the full role ARN with no trailing `*`, the rule can include a `condition` written in CEL, an expression language. The token's `https://sts.amazonaws.com/` claim has an `aws_account` field, and the condition matches that field against the publisher's AWS account ID.

Pinning the account this way adds a second check against a misconfigured `subject_prefix`. The condition tests the account rather than the role, so keep the prefix set to `arn:aws:iam::<account>:role/<role-name>` as well.